**Decision guide: do Tenant Restrictions fit your Claude deployment?**

Tenant Restrictions give IT administrators network-level access control for Claude. Four questions settle whether to adopt them.

**Is the goal to keep personal Claude accounts off the corporate network?** That is what the feature does: people on the network can reach approved organizational accounts only. The control also applies to artifacts, Claude Docs among them.

**Is the organization eligible?** Tenant Restrictions are available to members of Enterprise plans and Console organizations.

**Can the network proxy inject headers?** The feature depends on a proxy, and these platforms are supported:

| Platform | Mechanism |
|---|---|
| Cato Networks | Tenant Restriction policy |
| Cloudflare Zero Trust / Gateway | HTTP policy, add custom request headers |
| Island | Header injection in Island Enterprise Browser, Island Extension and Secure Web Gateway |
| Netskope | Header Insertion rules |
| Palo Alto Prisma Access | SaaS App Management |
| Zscaler ZIA | Cloud App Control policies |
| Generic HTTPS proxies | Header injection capability |

**Do the benefits match the need?** The feature supports data loss prevention by blocking personal account usage from corporate networks, and compliance by enforcing data residency and access policies. It controls shadow IT by preventing unauthorized Claude usage, and its audit trail gives complete visibility into access attempts.

One boundary matters for the decision. Networks with no tenant restrictions configured are not affected, and unmanaged networks keep standard authentication, so the control reaches only the traffic on networks where it has been set up. Existing API key authentication stays as it is.